**I work on Australian property matters. Is there anything in the Claude marketplace for running searches, and how would I get it?**

InfoTrack is the plugin to look at. It appears in the Claude marketplace at claude.com/marketplace/plugins/infotrack, where its one-line description reads "Australian legal, property and compliance searches". Property searches are therefore one of its three stated areas, alongside legal and compliance searches. To get it, open the InfoTrack listing and follow the link labelled "Add to Claude", which opens in a new tab.